When a Model Context Protocol (MCP) server makes a language model call in the middle of another server feature, it can behave agentically. The MCP feature that permits such nested LLM calls is Sampling, deprecated in protocol version `2026-07-28`. How those calls appear to the person using the application is left open: no specific interaction model is required by the protocol, so any interface pattern that fits the implementation is allowed.